When the thing being upgraded is the client library that an application uses to call the Claude API, and the upgrade crosses a major version, the developer needs a change list that can be trusted as final. The authoritative one is kept in that SDK's own repository on GitHub and is called a major-version upgrade guide. Its subject is the Anthropic SDK package itself, as with the Python SDK's guide for going from 0.x to 1.x.